`embed()`, `multimodal_embed()`, `contextualized_embed()`, and `rerank()` each serve a different kind of Voyage AI by MongoDB model. Text embedding models use `embed()`. Multimodal models are called with `multimodal_embed()` and contextualized chunk models with `contextualized_embed()`, in both cases instead of `embed()`. Rerankers, which order documents by relevance to a query, use `rerank()`. Voyage AI's embedding lineup spans general-purpose, multimodal, contextualized, and domain-specific models. A text call with the `voyageai` Python package looks like this:

```python
import voyageai

vo = voyageai.Client()

texts = ["Sample text 1", "Sample text 2"]

result = vo.embed(texts, model="voyage-4", input_type="document")
```